**A refused exchange that can be retried**

Forgetting to give a Linked billing app (Claude Platform, beta) its default workspace shows up late, at the last linking step. Your back end sends the one-time code to get a connection to the customer's organization and is turned away. The code is not used up by this refusal, so choose a default workspace and resend that same code while its 5-minute window is open. The error returned in this situation is `unauthorized_client`.